To find which aspect ratios and resolutions Sora 2 Image-to-Video supports in QuickDesign, the QuickDesign skill points to the model registry, which can be read with the QuickDesign CLI and `jq`:

```bash
quickdesign video models | jq '.data[] | select(.slug=="sora2-i2v")'
```

For the current price of an 8-second Sora 2 clip, the CLI has a separate command:

```bash
quickdesign cost sora2-i2v -d 8
```

Both commands use `sora2-i2v`, the slug that identifies the model.